**Pull request description: add Claude Haiku 5.5 to our model registry**

*Summary.* This change registers Claude Haiku 5.5, released October 7, 2026, in the internal table that maps each model to its IDs and output limits.

*Model IDs added*

| Platform | ID |
| :-- | :-- |
| Claude API | `claude-haiku-5-5` |
| Microsoft Foundry | `claude-haiku-5-5` |
| Claude Platform on AWS | `claude-haiku-5-5` |
| Claude Models on Google Cloud (Google managed) | `claude-haiku-5-5` |
| Claude Models on Google Cloud (Anthropic managed) | `claude-haiku-5-5` |
| Amazon Bedrock | `anthropic.claude-haiku-5-5` |
| Amazon Bedrock (bedrock-runtime) | `global.anthropic.claude-haiku-5-5` |

Reviewers should note that the two Bedrock rows differ from each other and are the only prefixed entries.

*Output limits.* The registry stores two numbers. The first, 128K tokens, applies to the synchronous Messages API. The second, 300K tokens, is a beta limit that requires both the Message Batches API and the `output-300k-2026-03-24` beta header, so our validator accepts it only when both conditions are met. The cost estimator halves input and output prices for Batch API requests, which carry a 50% discount.

*Allowlist for the 300K beta.* After this change the list holds nine models:

- Opus: Claude Opus 4.6, Claude Opus 4.7, Claude Opus 4.8, Claude Opus 5, Claude Opus 5.5
- Sonnet: Claude Sonnet 4.6, Claude Sonnet 5, Claude Sonnet 5.5
- Haiku: Claude Haiku 5.5

The check compares against these exact names and does not infer support from a family name such as Opus or Sonnet.